`search_jobs` is the one tool named in the ZipRecruiter plugin's listing in the Claude marketplace on claude.com. It appears alone under the listing's Tools heading. The plugin it belongs to lets users search ZipRecruiter jobs by job title or location and apply without leaving Claude.